Mei leads a private equity deal team and has written short instructions for reviewing documents. She asks IT to make them available in the Claude for Office add-in for her team only, without hosting a file anywhere.

The bootstrap response, per-user JSON from an admin-hosted endpoint, has a `skills` array of the skills loaded for that user. Each entry has a `name`, the skill identifier, and an optional `description` shown in the skill picker. It also sets either `content` or `url`, one or the other. Inline delivery uses `content`:

```json
"skills": [
  {
    "name": "compliance-check",
    "content": "IyBDb21wbGlhbmNlIGNoZWNrCgpSZXZpZXcgdGhlIGRvY3VtZW50IGZvci4uLg=="
  }
]
```

`content` holds base64 bytes of either a zip, meaning a full skill bundle with `SKILL.md` and assets, or the raw `SKILL.md` text. The `claude-for-msft-365-install` bootstrap command says the add-in detects which one it is on decode.